**Two remedies when trial responses run out of room**

Raising the output limit or lowering effort are the two fixes for trial responses that end at the limit after a Claude API request moves to adaptive thinking. Such responses report a `stop_reason` of `max_tokens`; the limit is the `max_tokens` parameter and the effort level is `output_config.effort`. The time to find them is a test on real sample requests, ahead of shifting traffic. That same run supplies answer quality and latency to set against the extended thinking results, along with thinking token usage, reported in `usage.output_tokens_details.thinking_tokens`.